**Resuming requests: resend or fix?**

A resuming request, in Claude Platform's Resumable Messages beta, is one that carries a resumption token to continue a turn. How to react to its failure depends on the kind of failure:

| Failure | Action |
| --- | --- |
| 429 error | Resend, same token |
| 5xx error, including a 529 with `resumption_token_check_unavailable` | Resend, same token |
| Stream `error` event | Resend, same token |
| Response never arrives | Resend, same token |
| 400 with a `resumption_` code | Apply that code's fix |
| `thread_` code | Follow the thread error steps |

Each retry that the API serves is billed.